**Keeping platform auth when a client is copied**

A platform client in Anthropic's Python SDK has its own authentication, and that auth has to carry over when the client is duplicated. To achieve this, the copy is constructed with `self.__class__(...)`, or with `super().copy(...)`, which does the same thing and is the form `AnthropicAWS` uses. Anyone who adds a client or a constructor argument must handle it likewise, says the repository's CLAUDE.md. The mechanism is an override of `copy()` on each platform client, together with the assignment `with_options = copy`.